A dental practice manager learns that a salesperson found her mobile number through FullEnrich, a contact-finding service that is also offered as a plugin in the Claude marketplace. She has never signed up for it and wonders whether she must create a login just to ask for removal.

She does not. No FullEnrich customer account is required to request opt-out or deletion, and individuals have two routes. One is the Do Not Sell My Information page at https://fullenrich.com/optout. The other is an email to support@fullenrich.com.

FullEnrich says that it handles these requests directly and that it removes the personal data it holds in response to deletion requests. The stated commitment covers data that FullEnrich itself holds.